A product manager at a fitness startup is tempted to cut an extra sign-in safeguard from the Zoom integration to ship sooner. She asks her developer what could actually go wrong without it.

The safeguard is PKCE (Proof Key for Code Exchange), an OAuth 2.0 extension. The Zoom plugin's PKCE guide, in Anthropic's knowledge-work-plugins repository, describes the attack it prevents. Without PKCE, an attacker intercepts the authorization code, which Zoom returns after a user approves access. The attacker exchanges that code using the `client_secret`, obtains the `access_token` and `refresh_token`, and gains full account access.

The guide notes that public clients such as mobile apps, SPAs and desktop apps cannot store secrets, because anyone can decompile or inspect the code and find one. It marks PKCE as required for those clients and optional for confidential, server-side ones.